`engine.create` is the hook through which a Claude Code mod adds a namespace to the mods API, `$`. The mod sets it up in its `register` function and returns the new namespace from the hook. In this JavaScript example the hook awaits `next(e)`, spreads the result, and adds `greeter`, which makes `$.greeter.hello` part of the API:

```javascript
on('engine.create', async ($, e, next) => {
  const api = await next(e)
  return { ...api, greeter: { hello: async ({ name }) => 'Hello, ' + name } }
})
```